Did the run finish normally, or did it break? When a Claude Managed Agents session has ended, the way to answer is to fetch the session, because the status value is identical in both cases. Normal completion and an unrecoverable error each leave the session in a final, unusable state that cannot be reversed. That state is called `terminated`. Code that maps it straight to "failed" will mislabel sessions that completed their work.